**Q: At what moment is it OK to actually execute my custom tool? Managed Agents, Python, async tools on.**

There are two start signals in a Claude Managed Agents session created with async tools, and `evaluated_permission` on the `agent.custom_tool_use` event tells you which applies.

With `allow`, the event itself is the signal, so start the tool right away. With `ask`, first send your decision:

```python
client.beta.sessions.events.send(session.id, events=[
    {"type": "user.tool_confirmation", "tool_use_id": call.id, "result": "allow"}
])
```

Sending it is not yet the signal. Remember the call, keep reading the stream, and start the tool when the server echoes your confirmation back. If you denied the call, or it arrived marked `deny`, don't run it. Neither path involves waiting for an idle event.